Before a large migration of her team's billing service, tech lead Fatima wants to read Claude's approach first. So far she has relied on writing "don't change anything yet" in the prompt.

The Claude Agent SDK's `plan` permission mode fits better. Claude explores the codebase and produces a plan, which suits code review or the start of a large change.

```python
from claude_agent_sdk import ClaudeAgentOptions

options = ClaudeAgentOptions(permission_mode="plan")
```

During planning, `AskUserQuestion` calls and most edits made with Claude's file tools outside protected paths reach her `canUseTool` callback, the function that handles calls needing approval. They arrive there even when an allow rule matches. Those edits also reach the callback when a `PreToolUse` hook returns `allow`, so Fatima's existing rules and hooks don't wave them through while Claude is planning.